**Q: Our slowest Claude API calls cluster around traffic peaks, and the logs show 429s right before them. The prompts are no longer than usual. What do I fix?**

Those 429 responses are rate-limit errors, and the retries that follow them can become the tail of your latency distribution. Keep rate-limit headroom, meaning a margin between your peak traffic and your limits, so that fewer requests need retrying. Also review the timeout and retry settings of your SDK client and compare them with your latency target, since settings that allow long waits or repeated attempts can exceed that target on their own. Anthropic's pages on errors and rate limits say which errors are retried and what limits apply.